The bash tool gives Claude a way to request system-level commands from the application that hosts the shell session. Typical examples in the Claude API include:

```bash
ps aux | grep python
df -h && free -m
export PATH=$PATH:/new/path && echo $PATH
```

The first line finds running Python processes. The second reports disk and memory usage. The third adds `/new/path` to the path and prints the result.